`curl -sI` reveals whether a Claude connector's MCP URL redirects to another host:

```
curl -sI https://your-server.example.com/your-mcp-path
```

Read the response status and the `Location` header. A `3xx` status pointing at a different host means that target is the URL to register, because the connector should use the address the server actually listens on. Typical culprits are apex-to-`www.` canonicalization, geographic or region routing, and vanity-domain-to-CDN redirects.